**WebView2 and IE11/Trident in Office on Windows**

WebView2 and IE11/Trident are the two WebView engines, the embedded browsers that host an add-in, that Office may use for the Claude Office add-in on Windows. According to the debug command of Anthropic's `claude-for-msft-365-install` plugin, current Microsoft 365 on Windows 10/11 with the WebView2 runtime gets Chromium, and this is the common case. Older perpetual Office, or a machine without the runtime, may still be on IE11/Trident. The engine in use decides how devtools are opened on the add-in.